After switching on visual option cards in her packaging-design agent, Amara ran it and saw no cards at all. Claude never paused to ask her anything, so there was nothing to display.

In the TypeScript Claude Agent SDK, `previewFormat: "html"` adds HTML previews to the options of the `AskUserQuestion` tool, Claude's tool for clarifying questions. Getting Claude to reach for that tool is a separate matter. The AskUserQuestion HTML previews demo in anthropics/claude-agent-sdk-demos passes two more options to `query()` for that purpose:

```ts
permissionMode: "plan",
tools: ["AskUserQuestion"],
toolConfig: { askUserQuestion: { previewFormat: "html" } }
```

`permissionMode: "plan"` nudges Claude to ask before acting, and `tools: ["AskUserQuestion"]` makes that tool the only one available. With all three lines in place, Amara's configuration matches the demo's: two options make Claude use the tool, and the third adds previews to its questions.